# Comparing the Kinds of Evals in Anthropic's Prompt Evaluations Course

The lesson titles of Anthropic's prompt evaluations course, found in the anthropics/courses GitHub repository, distinguish evaluations ("evals") by what does the grading: a human, code, or a model. Classification evals form a further topic that the course treats twice. The table shows where each subject is taught.

| Subject | Lesson | Title |
|---|---|---|
| Human-graded evals | 2 | "Writing human-graded evals with Anthropic's Workbench" |
| Code-graded evals | 3 | "Writing simple code-graded evals" |
| Classification evals | 4 | "Writing a classification eval" |
| Classification evals in promptfoo | 6 | "Writing classification evals with promptfoo" |
| Custom graders | 7 | "Custom graders with promptfoo" |
| Model-graded evals | 8 | "Model-graded evals with promptfoo" |
| Custom model-graded evals | 9 | "Custom model-graded evals with promptfoo" |

Two of the nine lessons are introductions and do not appear in the table. Lesson 1, "Evaluations 101", opens the course. Lesson 5, "Promptfoo for evals: an introduction", opens the run of five lessons, numbered 5 to 9, that all concern promptfoo.

The three grading approaches differ in their setting and their position. Human grading arrives first and is written with Anthropic's Workbench. Code grading follows immediately in lesson 3, whose title calls these evals "simple". Model grading arrives last and occupies two lessons, both with promptfoo, the second of which covers custom model-graded evals. Classification appears on both sides of the promptfoo introduction: once in lesson 4, and again with promptfoo in lesson 6.